**Two administrators, one lost edit**

At a game studio, Sofia saved a change in the Enterprise Admin Console for Claude Desktop while Raj's pipeline was working from a copy that it had read an hour earlier. The pipeline wrote its copy back, and Sofia's change vanished. Their workaround since then is to announce edits in a chat channel.

The Admin API has a field for this. In a POST to `https://api.anthropic.com/v1/organizations/desktop_config`, `expected_version` holds the `version` number from the read that the edit is based on. If anyone changed the configuration after that read, the write fails with `409`. Raj's pipeline then reads the configuration again and reapplies its change.

For the very first write, when nothing is saved yet, the value is `0`. When `expected_version` is left out, the last writer wins, which is how Sofia's edit was lost.